A gym manager has finished a month-long campaign and wants one view showing which posts are queued, what each says and which emails he still has to send himself.

At its final checkpoint, the canva-creator skill in Anthropic's small-business plugin has Claude render the campaign as an HTML artifact in the plugin's house style. The artifact appears alongside the text summary and never replaces it. It contains three things. The posting calendar is laid out as a table. Each row has a per-channel status pill reading scheduled, drafted or handoff. Each row also has a staged-post panel holding the approved caption or email copy and its export PNG link, the permanent image exported from Canva. The text summary still gives him the HubSpot link and the list of drafted emails.